**I already have a 30-slide PowerPoint file that I've been working on for weeks. Do I have to rebuild it in Claude Slides before Claude can help with it?**

No rebuild is needed. When your deck is already a PowerPoint file, Claude can work inside PowerPoint itself. The tutorial Building a PowerPoint with Claude covers that situation.

Claude Slides is a separate route: you ask for a deck in a conversation with Claude, and it opens beside the conversation, where you can edit, present and download it. For a presentation that exists as a PowerPoint file today, you can stay in PowerPoint and have Claude work there.